**Decision guide: fitting the Code Modernization plugin to your setup**

Code Modernization is a Claude Code plugin, in Anthropic's `claude-plugins-official` marketplace, for understanding, planning, rebuilding and verifying legacy code.

**If you want to watch progress as you work,** try the early-access live progress pane. Start with `CLAUDE_CODE_ENABLE_FUNCTION_HOOKS=1 claude` to turn on the early-access function hooks it needs; leaving the flag off changes nothing. Beside the transcript you get the code map, each part's progress, every built module's proof verdict and the next thing to run, whatever the language and whichever of the three ways of building is in use.

**If you run it from a script with `claude -p`,** set `CLAUDE_CODE_PRINT_BG_WAIT_CEILING_MS=0`. Long steps are background workflows, and a headless session stops waiting for them after 10 minutes; the setting lets `extract-rules`, `harden` and the other fan-out steps complete. Answer an approval gate by resuming the session with `--resume`.

**If you need one specialist,** invoke an agent directly instead of through a command. The choices are `legacy-analyst`, `business-rules-extractor`, `architecture-critic`, `security-auditor`, `test-engineer`, `version-delta-analyst`, `uplift-migrator` and `scaffolder`. The last two confine their writes to their own unit's directory.

**If the prompts or steps do not suit your stack,** fork them. The plugin's license is Apache 2.0, and its commands, agents and workflows are markdown and JavaScript.

**If you want prompts, templates and scripts for a large-scale language migration,** look at the separate public kit at anthropics/code-migration-kit-with-claude-code. The plugin is the guided, command-driven route from discovery through plan, build and proof, and either or both can be used.